**Length limits for a plugin description**

Between 10 and 2000 characters is the permitted length for a plugin's `description` in a Claude plugin marketplace checked by the `validate-plugins` GitHub action from anthropics/claude-plugins-community. The text must also neither begin nor end with whitespace. A nine-character description breaks the rule, and so does one with a trailing space. The action labels this rule invariant I3 and, under its default `warn-invariants` setting, treats breaches as WARN.